`content: null` on a `compaction` block means that threshold compaction produced no summary. Threshold compaction is the Claude Messages API beta (`compact-2026-01-12`) that summarizes older context when input tokens reach a trigger. The API ignores a block in this state, and nothing has been compacted. The client must keep the original messages instead of dropping the history that precedes the block. In the Python SDK the empty value appears as `None`.